During a hunt for a login bug, an agent on a model such as Claude Fable 5.2 makes two `read_file` calls, one on `auth.py` and one on `session.py`. Between them, the app's status line tells the user that the tokens in auth.py are good for an hour and that Claude is now looking at whether session.py refreshes them. That line, a finding plus a next step, is a progress update, made visible on the Claude Messages API by the beta setting `thinking.display: "updates"`.